**Q: Our mutual-TLS MCP server's log is full of refused connections from Claude Desktop on 3P, even though it works. On a second server that returns 401, the cert never gets sent. What's going on?**

Both observations have one cause. Each time, Claude Desktop first tries a remote server in `managedMcpServers` with no client certificate, and those attempts are the refusals in your log. It then reconnects with the certificate when the server rejects the TLS handshake, resets the connection, or answers HTTP 400, 403, 495, or 496.

Any other answer, HTTP 401 included, means Claude Desktop doesn't present the certificate. Change the second server to reject the handshake or return HTTP 403 when no certificate arrives.